**Postmortem: the skill rollback that could not remove a version**

*System.* A deployment tool manages skills on Claude Platform on AWS, where each API route is authorized by an IAM action in the `aws-external-anthropic` namespace.

*What happened.* The tool's role held `CreateSkill`, `GetSkill` and `DeleteSkill`. It created a skill with `POST /v1/skills` and read it back. `GetSkill` alone covered the four reads it made: `GET /v1/skills/{id}`, `GET /v1/skills/{id}/versions`, `GET /v1/skills/{id}/versions/{version}` and `GET /v1/skills/{id}/versions/{version}/content`. During a rollback, `DELETE /v1/skills/{id}/versions/{version}` was denied.

*Cause.* The role's author had assumed that every `DELETE` route needs a `Delete` action. Removing a skill version needs `UpdateSkill`, and so does adding one with `POST /v1/skills/{id}/versions`. `DeleteSkill` authorizes only `DELETE /v1/skills/{id}`.

*Fix.* The team added `aws-external-anthropic:UpdateSkill`.

*Follow-up.* The team checked where else the HTTP method misleads. The assumption holds for `DeleteFile` (`/v1/files/{id}`), `DeleteBatchInference` (`/v1/messages/batches/{id}`), `DeleteUserProfile` (`/v1/user_profiles/{id}`), `DeleteSession` (`/v1/sessions/{id}`) and `DeleteAccountTelemetryDestination` (`/v1/organizations/telemetry_destinations/{id}`). It fails for these routes:

| Route | Action |
| --- | --- |
| `POST /v1/organizations/external_keys` | `RegisterKey` |
| `DELETE /v1/organizations/external_keys/{id}` | `DisableKey` |
| `POST /v1/organizations/telemetry_destinations/{id}/workspaces/{workspace_id}` | `AddTelemetryDestinationWorkspace` |
| `DELETE /v1/organizations/telemetry_destinations/{id}/workspaces/{workspace_id}` | `RemoveTelemetryDestinationWorkspace` |

The last two actions apply only on a telemetry destination whose **Workspaces** option is **Selected**.